So that a customer can start a collaborative browsing session from a website, the page needs Zoom's script and a token. A script tag pointing to `https://cobrowse.zoom.us/sdk.js` supplies the first, and a request to the site's own token server at `/api/cobrowse-token` supplies the JSON Web Token. The session then begins with this code:

```javascript
const cobrowse = new ZoomCobrowse({
  sdkKey: 'YOUR_SDK_KEY',
  token: token.jwt
});

const session = await cobrowse.startSession();
```

This is the customer-side flow for the Zoom Cobrowse SDK as shown in the Zoom plugin's get-started guide.